Three actions in a macOS app built on the Zoom Video SDK are singled out for handling as explicit transitions: join, share, and leave. The advice is the last of three design-guidance items on a page titled macOS Architecture Concept. That page is part of the Video SDK skill in the Zoom plugin, a partner-built Claude plugin kept in Anthropic's knowledge-work-plugins repository on GitHub.